`disableAutoUpdates` and `egressProxyUrl` in a user's local configuration can take effect from Claude Desktop 18.19841.0, on a device whose profile sets only app-behavior keys. Each applies when the profile sets neither that key nor another key that makes the app take it from the profile alone. A local `disableAutoUpdates` lets the user turn off updates. A local `egressProxyUrl` that points at a proxy that no longer works stops Claude Desktop from reaching the inference provider; the fix is to remove it from the local configuration or set the proxy in the profile.